Do X keywords work like Google Search query match types, and are follower look-alikes guaranteed followers? One skill for Claude says no to both: the keywords should be used as signals, and the look-alikes should be treated as similar audiences. This guidance on X Ads (Twitter Ads) targeting belongs to `x-ads-audience-review`, a read-only skill in the X Ads - Automations.app plugin listed on the Claude marketplace.